**Q: One of our end customers just closed their account with us. I believe I can remove the profile we registered for them in Claude's User Profiles API. Is that so?**

That's right. The User Profiles API on the Claude platform has a Delete User Profile endpoint, and an end customer closing their account is an example Anthropic's API reference gives for using it:

```
DELETE /v1/user_profiles/{user_profile_id}
```

Put the ID of the customer's user profile in place of `{user_profile_id}`, and the call deletes that profile. The path is the same one used to get or update a single profile, and the `DELETE` method is what makes it a deletion.